An aquarium supply shop runs a Claude assistant with two opposite faults. Asked why a reef tank's corals are fading, it gives thin advice. Asked which filter cartridge fits a given pump, it takes too long and costs more than such a question deserves. The developer's first idea is to stop Claude reasoning altogether on the easy requests.

Effort is the better tool for both faults. It changes how readily and how deeply Claude thinks, that is, works through a problem before answering. The developer raises effort for the coral diagnoses, where answers are shallow, and lowers it for cartridge lookups, which are routine.

Switching thinking off is the weaker opening move. On the Messages API, `thinking: {"type": "disabled"}` works only on models that accept that value, and only a few models allow thinking to be turned off. Lower effort should be tried first.